**I edited a memory while the session waited for input. Will it pick that up?**

*The self-hosted session is sitting idle. I assumed the worker keeps refreshing its files.*

It does not. For self-hosted Claude Managed Agents (memory stores in beta), going idle makes an SDK worker upload the agent's changed files right away, but that step downloads nothing and deletes nothing. With no tool calls, no other sync occurs until the final sync.

The final sync runs when the session ends or when it has stayed idle for the worker's idle limit, which is 60 seconds by default and can be changed. Afterward, the worker removes the store directories it created. A running session receives store changes at a sync that follows a tool call.